# Design Note: Who Runs the Tool in a Claude Application Built on MCP

**Context.** An application server answers questions about a user's GitHub repositories by calling Claude. Its tools come from a GitHub MCP server through the Model Context Protocol (MCP). This note records which component acts when Claude replies with a tool use request, meaning a response that asks for a tool to be called with certain arguments.

**Proposal under review.** One draft had the application server read Claude's tool use request and call GitHub itself.

**Decision.** The draft was rejected, because it puts execution in the wrong component. In an MCP-based application, running tools is the MCP server's job. The application server recognizes that Claude wants a tool and asks the MCP client to run it, passing along the arguments Claude gave.

**Responsibilities.**

| Component | Responsibility when a tool is called |
|---|---|
| Application server | Notices the tool use request and delegates it to the MCP client |
| MCP client | Sends a `CallToolRequest` and receives the `CallToolResult` |
| MCP server | Makes the real request to the external service and returns the data |
| GitHub | Responds with the repository data |

**Reasoning.** The MCP client is the bridge between the application server and MCP servers, and all of an MCP server's tools are reached through it. Its `CallToolRequest` means "run this specific tool with these arguments", and the matching `CallToolResult` carries the execution results. For the repository question, the GitHub MCP server receives the request, fetches the user's repositories from GitHub, wraps what GitHub returns in a `CallToolResult`, and sends it back to the MCP client.